A model in an agent that uses MCP event subscriptions sees incoming events, such as a new PagerDuty incident, and nothing of the delivery loop that fetched them. Whether they came by poll, push or webhook was decided elsewhere. In SEP-3415, the Final Events extension proposal of 2026-10-05 for Model Context Protocol revision `2026-07-28` onward, both the choice of mode and the running of the loop belong to the client SDK.